**I'm getting a 404 when I request a cloud session's transcript from the Claude Compliance API. Does that mean the session was deleted?**

Deletion is one possibility among several. The remote session messages endpoint, `/v1/compliance/apps/sessions/remote/{session_id}/messages`, answers 404 Not Found in these cases:

- The session's status is `pending`.
- No such session exists.
- The session has been deleted.
- The session belongs to an organization that your Compliance Access Key cannot read.

Since all four produce the same status code, the 404 status isn't proof of deletion. Verify the ID, whether the session is `pending`, and which Claude Enterprise organizations your key covers. Using the wrong key type looks different: an Admin API key (`sk-ant-admin01-...`) receives 403 Forbidden.